**I have unattended Claude Code jobs that plan. Are any sessions exempt from the February 16, 2027 switch to permission prompts?**

Yes. That change lets permission prompts replace the auto mode classifier's review in plan mode for certain sessions on v2.1.348 or later, but it doesn't apply when:

* You go into plan mode straight from auto mode
* Your `-p` or Agent SDK run has nothing that can answer a permission prompt
* The session is a Desktop scheduled task that nobody has joined
* The session is a cloud scheduled task

These exemptions don't hold if you enter plan mode from `dontAsk` mode. In an affected session entered that way, Claude Code denies commands that need approval.